**What to install before enabling Claude Code spell checking**

Underlining typos in the Claude Code prompt depends on an external program that Claude Code can find on your `PATH`. The search order is identical across platforms, Windows included, where a package manager's `.cmd` shim is accepted: aspell first, hunspell second, ispell last, with the first match being the one that runs. To test whether yours is visible, try one of these in a terminal:

```bash
aspell --version     # if you installed aspell
hunspell --version   # if you installed hunspell
ispell -v            # if you installed ispell
```